**Two Compliance Statements Compared**

A protocol written from the NIH/FDA template in Anthropic's clinical-trial-protocol skill (anthropics/healthcare repository) begins with a Statement of Compliance. It must say that the trial will be conducted in compliance with the protocol, International Conference on Harmonisation Good Clinical Practice (ICH GCP) and applicable state, local and federal regulatory requirements. The template offers two example statements, and the author selects one.

| | Statement 1 | Statement 2 |
|---|---|---|
| Standards cited | ICH GCP and the US Code of Federal Regulations (CFR) applicable to clinical studies: 45 CFR Part 46, 21 CFR Part 50, 21 CFR Part 56, 21 CFR Part 312, and/or 21 CFR Part 812 | ICH GCP, applicable US CFR, and the Terms and Conditions of Award of the funding NIH Institute or Center |
| Who has completed Human Subjects Protection and ICH GCP Training | NIH-funded investigators and site staff responsible for the conduct, management or oversight of NIH-funded trials | All personnel involved in the conduct of the study |

Statement 2 also contains a Principal Investigator assurance. No protocol deviation or change will occur without prior agreement from the Investigational New Drug (IND) or Investigational Device Exemption (IDE) sponsor and the funding agency, plus documented Institutional Review Board (IRB) approval. The exception is a change necessary to eliminate an immediate hazard to trial participants.

On IRB review the two statements agree. The protocol and the consent form both need approval before any participant is enrolled, and an amendment needs IRB review and approval before it is implemented. Every change to the consent form is IRB-approved, and a determination is made on whether participants who consented on a previously approved form must give new consent.